# Annotated command: an agent defined entirely on standard input

The command below creates an agent with `ant`, the Claude API's CLI, without any body flags. Agents are a beta resource, so they sit under the `beta:` prefix, and `ant` sends the matching `anthropic-beta` header automatically.

```bash
ant beta:agents create <<'YAML'
name: Research Agent
model: claude-opus-5-6
system: |
  You are a research assistant. Cite sources for every claim.
tools:
  - type: agent_toolset_20260401
YAML
```

**First line.** `<<'YAML'` opens a heredoc, which feeds the following lines to standard input. The quotes around the delimiter keep the shell from expanding variables in them.

**`name` and `model`.** These are ordinary fields of the request body. A stdin document may be JSON or YAML, and it suits nested or multiline bodies. `ant` sends all of its fields, even nested ones that have no corresponding flag.

**`system: |` and `tools:`.** The first holds multiline text, and the second lists a single tool entry. The final `YAML` closes the document.

## When the definition lives elsewhere

If another command generates the body, save it and redirect the file. Piping is unsafe, because a late document can be omitted from the request silently. This version also captures the new agent's ID:

```bash
AGENT_ID=$(ant beta:agents create --transform id --raw-output < body.json)
```

`--transform id` selects one field of the response, and `--raw-output` prints it without JSON quotes, as `jq -r` would. `--format raw` is a different option and doesn't do this.

A saved document also deserves a read before use. `ant` expands `@` references such as `@./notes.txt`, sending the contents of any file you can read. Supply only documents whose origin you trust as much as your own command line.